**Q: Got added late to a very long email chain with a spreadsheet and a Word file attached. Fastest way to catch up in Outlook?**

Ask Claude for Outlook, the Claude add-in for the Outlook inbox and calendar, to summarize the thread. It breaks a long thread into the decisions that were made, the items still open, and who owes what. The summary carries per-email citations, so you can see which message each point came from.

You don't need to open the attachments either, as long as they are `.docx` or `.xlsx` files, because Claude for Outlook reads those inline. One caveat: in Outlook on the web with Chrome or Microsoft Edge at version 137 or earlier, Claude may not be able to read attachments.